**Keeping one account per person across website and connector**

Maria uses Claude to sign in on a company's website, and later adds that company's connector in Claude with **Continue with Claude** (beta). Should the website and the connector rely on different Claude Console OAuth apps, she can end up with a second account, because each app hands out its own identifier for her. That identifier is `sub`. Sharing a single app between product and connector avoids the mismatch.